**Listing images, videos, files and tags, and checking usage**

Seeing which images, videos, files or tags exist calls for a listing tool, and one Claude marketplace connector names a separate one for each: `list-images`, `list-videos`, `list-files` and `list-tags`. For usage information, the same tool set contains `get-usage-details`. The connector in question is Cloudinary, listed under the tagline "Manage, transform and deliver your images & videos."